Token logging that reads only `usage.input_tokens` and `usage.output_tokens` would record 0 and 0 for Anthropic's example of a conversation summary returned by `claude-opus-5-6` on the Claude API. The summarization's real counts in that on-demand compaction example (beta header `compact-2026-09-04`) are nested one level down, as `{"type": "compaction", "input_tokens": 144, "output_tokens": 276}`. The array that holds this entry is `usage.iterations`.